**How to connect Vertiso Memory and carry work between sessions**

Vertiso Memory is a memory plugin for AI agents, listed in the Claude marketplace on claude.com. It offers its tools over MCP, the protocol through which a client application calls a server's tools. These steps follow what its listing states.

1. **Check that the service is offered where you are.** Vertiso Memory is available worldwide, with two exceptions: places where applicable law prohibits it, and places that its service providers do not support.

2. **Confirm that your client qualifies.** The requirement is an MCP client that supports OAuth, the authorization method used for sign-in. The listing says that any such client works.

3. **Add the server URL.** Entering the URL in your client is how the connection is made.

4. **Finish in the browser.** Client registration and sign-in both happen there, so you never paste an API key.

5. **Look over the tools.** The listing names 14:

```
archive_memory
forget
get_memory
goodbye
handoff
handoff_resume
hello
list_recent
recall
remember
search
unarchive_memory
update_memory
whoami
```

6. **Use the session tools when work spans more than one sitting or device.** The listing gives hello, handoff and wrap-up as examples of session tools and says that they let work continue cleanly across sessions and devices. Both `hello` and `handoff` appear under those names among the 14 tools. Wrap-up is mentioned in the description, but no entry in the tool list carries that name.